Claude Desktop on third-party (3P), the mode that routes inference through a provider the organization configures, gives administrators the admin console, endpoint or gateway configuration, and distribution of skills, hooks and plugins. It also has skill scanning, a status line, an organization announcement, an MCP (Model Context Protocol) server allowlist and feature toggles. Ready-made projects for users, incognito chats for users, auto-updates, per-user usage caps, user management via UI, RBAC (role-based access control) and data retention policies are available as well.